**Decision Guide: Running and Maintaining `/litigation-legal:oc-status`**

In the Litigation Counsel Plugin (`litigation-legal`) from Anthropic's claude-for-legal repository, the `/litigation-legal:oc-status` command prepares draft emails that request status updates from outside counsel (OC). The questions below cover the choices that come up in using it.

**Do you want drafts on a regular rhythm?** Use `/litigation-legal:oc-status --setup-schedule` to register the schedule. The scheduled cadence is weekly, on Monday morning, and it applies only when the schedule has been set up.

**Do you need drafts now, outside the Monday run?** Ad hoc runs are available at any time. Entering `/litigation-legal:oc-status` by itself uses the default filter.

**Is only one matter in question?** Add the matter's slug, its short identifier: `/litigation-legal:oc-status --slug=[slug]` limits the run to that single matter.

**Is the Gmail MCP authenticated?** If this Gmail integration, an MCP server that you configure yourself, is authenticated, Gmail drafts appear in your inbox in addition to the markdown files written under `oc-status/`. Without the integration, the plugin writes its output to files for manual sending.

**Which copy should you act on, and which is the record?** Gmail drafts serve as the action layer. The markdown files serve as the persistent record.

**Can an old dated folder be removed?** Dated folders pile up in `oc-status/` as runs continue. The folder's README says that nothing needs them once outside counsel has responded and the matter's history is updated, and its housekeeping advice reads: "Feel free to delete older than 30 days."